**`CMA_CONSOLE__SERVE`**

`CMA_CONSOLE__SERVE` is the environment variable for the setting `console.serve` on a self-hosted Claude Managed Agents server. The setting decides whether the console on your server is served, and its default is `true`. As a key, it goes in the server's YAML settings file: `compose.config.yaml` with Docker Compose, or the `server.config` value of the server Helm chart with Kubernetes.